**Anthropic Go SDK: I have a func that returns a SPIFFE JWT-SVID. Where does it plug in?**

Pass it to `option.WithFederationTokenProvider` when you build the client in `github.com/anthropics/anthropic-sdk-go/v2`. That option sets up Workload Identity Federation, which exchanges the JWT-SVID (your workload's signed identity token) for an Anthropic access token. Here `fetchJWTSVID` is your function, of type `func(ctx context.Context) (string, error)`:

```go
client := anthropic.NewClient(
	option.WithFederationTokenProvider(fetchJWTSVID, option.FederationOptions{
		FederationRuleID: os.Getenv("ANTHROPIC_FEDERATION_RULE_ID"),
		OrganizationID:   os.Getenv("ANTHROPIC_ORGANIZATION_ID"),
		ServiceAccountID: os.Getenv("ANTHROPIC_SERVICE_ACCOUNT_ID"),
		WorkspaceID:      os.Getenv("ANTHROPIC_WORKSPACE_ID"),
	}),
)

message, err := client.Messages.New(ctx, anthropic.MessageNewParams{
	Model:     anthropic.ModelClaudeOpus5_6,
	MaxTokens: 1024,
	Messages: []anthropic.MessageParam{
		anthropic.NewUserMessage(anthropic.NewTextBlock("Hello, Claude")),
	},
})
```

The `option` package is imported from `github.com/anthropics/anthropic-sdk-go/v2/option`. The SDK invokes your provider ahead of every token exchange, and `client.Messages.New` needs nothing federation-specific.